**`summarizeDocument()` and `summarizeLongDocument()` across languages**

`summarizeDocument()` and `summarizeLongDocument()` are the names that the TypeScript, Go and Java versions of Anthropic's legal summarization example give to its two functions. The first has Claude summarize a text in one pass. The second splits a document into chunks, summarizes each, and merges the results. Both are functions defined in the example code, and the other languages spell them differently:

| Language | Single pass | Chunk and merge |
| --- | --- | --- |
| Python | `summarize_document()` | `summarize_long_document()` |
| TypeScript, Go, Java | `summarizeDocument()` | `summarizeLongDocument()` |
| PHP | `$summarizeDocument()` | `$summarizeLongDocument()` |
| C# | `SummarizeDocument()` | `SummarizeLongDocument()` |